**Feature specification: monthly usage export per customer**

*Goal.* Produce a file with one line per customer of our Linked billing app for a chosen month. Linked billing is a feature of Claude Platform OAuth, a Beta Service, and each linked customer corresponds to a user profile (`uprof_…`) in our organization.

*Data source.* The export reads the Usage and Cost Analytics API. That API reports usage for each user profile and, like the Claude Console, includes the requests we pay for along with those the customer pays for. The export therefore reflects a customer's activity regardless of payer.

*Authentication.* The job uses an Admin API credential. An Admin API key qualifies, and so does an OAuth access token with the `org:admin` scope. The app's operator service account must not be used, since its federation rule grants `workspace:developer` by default, not `org:admin`.

*Query shape.* Either the usage endpoint or the cost endpoint can supply the rows. To get exactly one row per profile:

1. Group by `user_profile_id` and by nothing else.
2. Send no `time_bucket_width`.

*Handling of results.*

| Situation | API result | Export behavior |
| --- | --- | --- |
| Customer had usage in the month | One row with their profile ID | Write the line |
| Customer had no usage in the month | No row | Fill in the line from our stored profile IDs, marked as no usage |
| Usage that named no profile | Row with null `user_profile_id` | Write as "unattributed" |
| Usage metered outside requests, such as code execution container time | The null row as well | Same "unattributed" line |

*Acceptance.* Every stored profile appears once, and the null row is never assigned to a customer.